A PDF that was already "redacted" with black boxes or black bars, or in Preview or Acrobat, can be checked again from Claude for sensitive content. The tool for this is omitly-redaction, included in the Omitly plugin in the Claude marketplace. Its other listed use comes before a local PDF leaves the machine, when it looks for sensitive content that remains exposed or recoverable.